# Worked example: testing a Claude Code mod that counts tool calls

The mod in this example, `first-mod`, is a Claude Code plugin (v2.1.287 or later) whose `tool.call` hook counts tool calls and whose `/tally` command reports the count. A mod test fires the events that the hooks handle and then checks what the hooks did. Save this TypeScript file as `first-mod/tests/first-mod.test.ts`:

```typescript
import { expect, test } from 'claude-code/testing'

test('/tally reports the tool calls the mod has seen', async ($, on) => {
  on('tool.call', () => ({ result: 'ok' }))

  await $.tool.call({ tool: 'Bash', command: 'ls' })
  await $.tool.call({ tool: 'Read', file_path: 'README.md' })

  const answer = await $.command.run({ command: 'tally', args: '' })
  expect(answer.text).toBe('Claude has made 2 tool calls since this mod loaded')
})
```

The first line of the test body stands in for Claude Code: it replies `{ result: 'ok' }` to every tool call, so `ls` never executes and `README.md` is never read. The two `$.tool.call` lines then fire the calls that the mod's hook counts. Last, `$.command.run` invokes `/tally`, and the assertion compares the `text` field of the reply with the expected sentence.

From the `first-mod` directory, run the tests in your shell:

```bash
claude plugin test
```

No Claude Code session, sign-in or network is involved. The command prints:

```text
tests/first-mod.test.ts:
(pass) /tally reports the tool calls the mod has seen [22.87ms]

 1 pass
 0 fail
Ran 1 test across 1 file. [0.19s]
```

Every test appears by name with its result, and the pass and fail counts follow. Your bracketed timings will differ, because they change between runs.